Two conditions must hold before Anthropic's traffic to a private MCP server passes through an MCP tunnel. First, the host in the server's URL has to be a subdomain of the tunnel's domain. Second, the tunnel needs a certificate, because a tunnel without one turns MCP traffic away. In the Anthropic Terraform provider, the domain is the `domain` attribute of `anthropic_beta_tunnel`, and the certificate is the `anthropic_beta_tunnel_certificate` resource.